**Claude Tag read-only mode and people's reply mode choices**

Claude Tag read-only mode leaves a channel's reply mode open to change. The reply mode, `reply_mode` in the Claude Tag API, determines how Claude takes part in a Slack channel. While read-only mode is on, a person can still choose a mode in Slack or claude.ai, and that choice replaces the stored value. The Claude Tag API is a beta for Claude Enterprise organizations.